**How to set up the Benchling connector in Claude**

The Benchling connector gives Claude access to data in the Benchling R&D platform, and it works through Claude's support for remote connectors. Setup starts with a check on the Benchling side and continues in Claude.

**Confirm eligibility**

The integration is open to Benchling customers who meet all three of these criteria:

1. Benchling AI (Deep Research) is enabled in the Benchling tenant.
2. The customer has API access: the V3 APIs, including the AI Agents endpoint.
3. Benchling remote MCP (Model Context Protocol) is enabled for the tenant.

With those in place, nothing further is needed beyond connecting Claude to the Benchling connector and authenticating with Benchling login credentials.

**Add the connector as an Organization Owner (Claude Team and Enterprise plans)**

1. Go to Admin settings > Connectors.
2. Click "Browse connectors".
3. Click "Benchling".
4. Click "Add to your team".
5. Click the link provided to get a Server URL from Benchling.
6. Paste the Server URL into the field provided.
7. Click "Continue".

**Connect as an individual Claude user**

1. Go to Settings > Connectors.
2. Click "Connect".
3. Follow the instructions to authenticate with your Benchling account.

The two procedures begin in different places. The Organization Owner works in Admin settings and supplies the Server URL obtained from Benchling, while an individual user works in Settings and signs in with a Benchling account. Benchling's MCP Server Documentation holds further details on access and on the technical side of the integration.